**When can application code see a failed tool call?**

The tool runner, a beta helper in Anthropic's SDKs for the Claude API, catches a tool's failure and reports it to Claude as a tool result marked `is_error: true`. An application that wants to halt on a failure, or reword it, has to act before that result is sent. The SDKs offer different moments for doing so.

*Inside the tool only.* Go and Java do not currently support intercepting errors on their way to Claude. The Go runner converts an error returned from the handler internally, so a handler that wants custom content catches the error and returns a result instead. The Java runner converts any exception thrown from a tool's function automatically, so the function catches the exception and returns its own content.

*Through manual message handling.* The PHP runner catches exceptions from a tool's `run` closure and forwards them as error results, and it does not currently expose results before appending them. Inspecting or replacing the error content takes the manual `pushMessages()` pattern.

*Between two requests.* Ruby has no hook that returns tool results, but stepping leaves a gap. After `runner.next_message` returns, the turn's tools have run and their results form the last, user-role entry of `runner.params[:messages]`. A loop can stop when there is no message, confirm that the entry's `:role` is `:user` and its `:content` is an Array, and then look for `block[:type] == :tool_result && block[:is_error]`. It raises to abort or logs and lets Claude respond, and it exits once `message.stop_reason != :tool_use`.

*In a loop the developer writes.* The Rust SDK has no tool runner, so Rust programs use the manual tool-use loop.